Creating a memory store and then starting a session that uses it means two requests with two different beta values in Claude Managed Agents. The second request, even though it attaches the store, hits a session endpoint and therefore carries `managed-agents-2026-04-01`. Amazon Bedrock users send that same value on the first request too and must leave out the memory-specific header. Everywhere else, the request that creates or otherwise operates on the store (the beta container for cross-session text documents) carries `agent-memory-2026-07-22`, without the session header alongside it.